**Questions and answers: the AWS Marketplace plugin in the Claude marketplace**

*What is it?*
AWS Marketplace is a plugin listed in the Claude marketplace on claude.com. Its tagline reads "Discover, evaluate, and buy solutions for the cloud."

*What is it for?*
It gives users access to AWS Marketplace directly from Claude so that they can discover cloud solutions, evaluate them and procure them.

*How many tools does it have?*
The listing shows 11. Arranged by their opening verb, they are:

- ask: `ask_aws_marketplace`
- search: `search_aws_marketplace_solutions`
- generate: `generate_aws_marketplace_file_upload_url`
- get: `get_aws_marketplace_solution`, `get_aws_marketplace_related_solutions`, `get_aws_marketplace_uploaded_files`, `get_aws_marketplace_recommendations_report`, `get_aws_marketplace_comparisons_report`, `get_aws_marketplace_evaluation_report`
- delete: `delete_aws_marketplace_uploaded_file`, `delete_aws_marketplace_conversation`

*Do any of the tools deal with files?*
Three of them do, judging by their names. `generate_aws_marketplace_file_upload_url` refers to a URL for uploading a file, `get_aws_marketplace_uploaded_files` refers to the files already uploaded, and `delete_aws_marketplace_uploaded_file` refers to removing one of them.

*Which tools delete something?*
Two names start with `delete`. One targets an uploaded file and belongs with the other file tools. The other, `delete_aws_marketplace_conversation`, targets a conversation.

*How is it added?*
The plugin's page in the Claude marketplace carries an "Add to Claude" link, which opens in a new tab.